**Q: My task on the Claude API needs careful reasoning, but the final output is just a couple of fields. Should I prompt for a terse reply?**

Prompting alone has a side effect: asking for a shorter answer also shortens the model's reasoning. In a November 2026 Claude Cookbook test, requesting a two-line answer reduced thinking from about 2,100 tokens to about 300.

Control the two separately instead. Use structured outputs for the answer, which constrain the response to a JSON schema sent in `output_config.format`, and set how much the model thinks with the effort setting. Keep the schema stable. The first request with a new schema takes longer while the API turns it into rules, which stay cached for 24 hours after their last use.